**Q: I assumed the tres-export-3rd-party-contacts skill in the TRES Finance plugin is also how I'd look up a contact we already saved. Is that right?**

No. The skill's description says not to trigger it for viewing existing contacts or searching the address book. It is only for extracting new 3rd-party addresses, the ones your organization doesn't own, from transaction data.

It is meant to trigger when you want to export, list or identify 3rd-party addresses, counterparties or external addresses from your transactions, even if you never use the word "contacts". Requests to prepare a contacts import file, find unknown addresses, or build an address book from transaction history also count. So "list the counterparties in our transactions" fits, while "show me my saved contacts" does not.